**Q: Brand new to this. Where do I click to begin a blank slide deck in Claude Desktop for Claude for Government?**

Use the Artifacts page. Click **Artifacts** in the sidebar, look under **Make something new**, and click the **Slides** card. For a design, such as a mockup, poster, or web page, click the **Design** card instead. A blank deck or design opens beside a message box, where you tell Claude what to make.

If a card is missing, your administrators may not have turned that type on: you see a card only for each one they enabled, so you might have **Design** without **Slides** or the reverse. Design and Slides are in beta and require Claude Desktop 6.6395.0 or later.